**Unlisted Bundle grants are just dead leftovers, right?**

*I heard that reading a Claude Tag Bundle's repositories skips some access. I figured it only skips things that no longer work.*

That assumption is unsafe. The Claude Tag API, a beta for Claude Enterprise organizations only, leaves four kinds of access out of Get Bundle Repositories, and none should be treated as harmless.

Two kinds can be write access: access to a personal account's repositories, and access through a GitHub Enterprise host that uses a port other than 443 or is set up twice.

The other two can return. Access to a disconnected GitHub organization can work and be listed again if the connection comes back. The same goes for a repository that the GitHub App stopped reaching, if that repository comes back.